**Overheard while pairing on a Python file-editing assistant**

Priya and Tom are connecting Claude's text editor tool to the Messages API with the Python SDK and `claude-opus-5-6`.

**Tom:** I started drafting an input schema for the edit parameters.

**Priya:** Delete it. Other tools need one from us, but this tool is schema-less. Its schema lives inside Claude's model, and we couldn't modify it if we wanted to.

**Tom:** So what goes in `tools`?

**Priya:** A type and a name. For Claude 4 and later models the type is `text_editor_20250728`:

```python
tools=[{"type": "text_editor_20250728", "name": "str_replace_based_edit_tool"}]
```

**Tom:** With no schema of our own, where do the arguments show up?

**Priya:** In the `input` of the `tool_use` block, the piece of the response that describes the call. The handler pulls out two values first:

```python
input_params = tool_call.input
command = input_params.get("command", "")
file_path = input_params.get("path", "")
```

After that, `match command:` sends the call to the right file operation.

**Tom:** Why the empty strings?

**Priya:** They are the defaults that `.get` returns when a key is absent.

**Tom:** Once we've edited the file, can I send a request containing only the result?

**Priya:** Follow the pattern of the `primes.py` syntax-error fix, where the request reporting the edit carried much more. That `client.messages.create` call resent the previous messages and included Claude's assistant turn in full, the explanatory `text` block as well as the `tool_use` block. The `tool_result` came after that.

**Tom:** And `tools`? We already declared it on the first call.

**Priya:** That follow-up request passed the same `tools` definition again, so ours will too.